**I thought a Messages request was limited to one Agent Skill, so I've been chaining calls: analysis first, slides second. Necessary?**

It isn't. In the Claude API, `container["skills"]` is a list, and a single `client.messages.create` call can hold several entries. Each entry has a `type`, a `skill_id`, and a `version`, and you can mix Anthropic's pre-built Skills with custom ones you uploaded. Skills run through the code execution tool, so include it in `tools`. In the Python SDK:

```python
client = anthropic.Anthropic()

response = client.messages.create(
    model="claude-opus-5-6",
    max_tokens=4096,
    container={
        "skills": [
            {"type": "anthropic", "skill_id": "xlsx", "version": "latest"},
            {"type": "anthropic", "skill_id": "pptx", "version": "latest"},
            {
                "type": "custom",
                "skill_id": "skill_01AbCdEfGhIjKlMnOpQrStUv",
                "version": "latest",
            },
        ]
    },
    messages=[
        {"role": "user", "content": "Analyze sales data and create a presentation"}
    ],
    tools=[{"type": "code_execution_20250825", "name": "code_execution"}],
)
```